**Anthropic's plugin catalog is absent from marketplace listings**

Anthropic's own catalog never appears in real results from `GET /v1/organizations/plugin_marketplaces`, even though the sample response for that call shows `"source": "directory"`, the value that stands for the catalog. A Claude Enterprise organization instead sees marketplaces of uploaded Plugins, marked `manual`, and marketplaces synchronized from a Git repository, marked `github`, `gitlab` or `public_git`. Unnamed values can also come back exactly as stored. The Plugins API's List Plugin Marketplaces endpoint reports this origin in each object's `source` field.